If a permission on agents, sessions, environments or vaults ends in any verb other than `get` or `list`, only two predefined IAM roles supply it on Claude Models on Google Cloud (Anthropic managed): `roles/claude.user` and `roles/claude.admin`. Permissions there take the short form `resource.verb`. The read-only pairs `agents.get` and `agents.list`, `sessions.get` and `sessions.list`, `environments.get` and `environments.list`, and `vaults.get` and `vaults.list` make up all that the third role holds on these four resources. That third role is `roles/claude.viewer`, shown under the display name Claude Viewer.